**Q: Two nearly identical requests to Claude, and the second one missed the prompt cache. I've always assumed the only way to find out why is to diff the payloads by hand. Is that still true?**

It isn't the only way. The beta Claude Messages API (`POST /v1/messages`) has an optional `diagnostics` body parameter for request-level diagnostics. Supply `previous_message_id` for the earlier request you want to compare against:

```json
{
  "diagnostics": {"previous_message_id": "<ID of the earlier message>"}
}
```

The response then includes `diagnostics.cache_miss_reason`, which explains any prompt-cache divergence from that prior request.